**Semgrep (Claude Code plugin)**

Semgrep is a security plugin for Claude Code, listed in the claude.com plugin marketplace. Its listing gives it two jobs. The first is detection: the plugin catches security vulnerabilities in real time as Claude writes code. The second is prevention: it guides Claude to write secure code from the start. Both jobs take place inside the user's Claude Code workflow.